**Q: Let me check that I've read this right. In the cwc-workshops incident runbook skill, if a deploy matches the latency jump, the agent reads the code change before searching any logs?**

Yes, that is the order. In `incident-triage-runbook`, part of Anthropic's "Ship Your First Managed Agent" workshop, a deploy that lines up with the metric change sends the agent to pull that deploy's diff and read it. It checks the diff against the runbook's list of known failure patterns, titled "Things that have burned us", which includes items such as a new query with no index and a blocking call in an async handler.

Only after that does the agent grep the log. The instruction is "Then grep the log to confirm. Don't grep to fish." The search is meant to verify a hypothesis already formed from the diff.